The job-post-builder skill's gotchas file, in Anthropic's small-business plugin, states that "The user's format is the source of truth." When a user has an existing job post, its layout therefore takes priority over the skill's own reference structure in `job-post-structure.md` unless the user agrees to changes. The file's reason is that overriding the format silently may conflict with internal HR or legal standards the user hasn't mentioned, so Claude is told to ask before adding sections.